A 10 percent premium over global endpoint pricing applies to some Claude traffic on Amazon Bedrock's `bedrock-runtime` endpoint. The premium covers Claude 4.5 and later models outside AWS GovCloud, and it comes with the endpoint type that routes traffic through specific geographic regions. That type is the required one where data residency and compliance requirements exist. These are regional endpoints, also marked as CRIS.